**I'm new to all this. If I install ZSky in Claude and describe a scene, will it create the picture for me, or at least write a prompt I could use in an image generator?**

It will do neither. The ZSky plugin generates no images, video or audio, and it writes no prompts. What it does is finish images you already have. Once you have a picture, ZSky's listing on the Claude marketplace says the plugin can turn it into a YouTube thumbnail or cover with a correctly spelled headline, export it as a matched ad set, produce exact sizes or convert the file. The original picture has to come from you.